`resources->add()` and `resources->delete()` are a pair of beta methods under `$client->beta->sessions` in the Claude PHP SDK. The first attaches an uploaded file to a Claude Managed Agents session that is already open, so the file need not be mounted at creation. It returns a resource, the attachment itself, with an ID such as `sesrsc_01ABC...`. The second takes that resource ID plus `sessionID:` and detaches it.

```php
$resource = $client->beta->sessions->resources->add(
    $session->id,
    type: 'file',
    fileID: $file->id,
);

$client->beta->sessions->resources->delete($resource->id, sessionID: $session->id);
```